**Once the Model Builder agent has produced the spreadsheet, does anything check the numbers?**

The `auditor` leaf worker does that job. In the Model Builder managed-agent template from Anthropic's anthropics/financial-services repository, `auditor` re-checks ties and balances after the `builder` worker writes `./out/model.xlsx`. Its access is narrow: it has only the `Read` and `Grep` tools and no connectors. It therefore has neither `Write` nor `Edit`, both of which belong to `builder`, and it has no link to CapIQ or Daloopa. This re-verification is one of the two purposes that the template gives for dividing work among its workers, the other being artifact isolation.